**Could server-side compaction let a long Claude run dodge its task budget by repeatedly shrinking the context?**

No. With task budgets (Claude API beta, header `task-budgets-2026-03-13`), the budget belongs to an agentic turn, meaning everything Claude does in response to one user message without tool results. Server-side compaction, which summarizes conversation context, doesn't reset it mid-turn: tokens the turn consumed before the compaction still count.

Tokens from before the turn are treated differently. They don't count, even when a compaction at the start of the turn summarizes them. Today that exclusion applies only to the budget carried across a server-side compaction. Earlier turns' history still counts against the countdown for as long as it remains in the context.